A project manager who shipped automation quickly at a retailer has just joined a bank. Her first schedule assumes the same pace, and she is puzzled when the engineers tell her it is too aggressive.

Anthropic's article "Building AI agents for financial services" explains the difference. It says banks and financial institutions face challenges that make implementing AI agents, or autonomous AI systems, more complex than typical enterprise deployments. Every decision potentially affects customer finances, regulatory compliance and institutional risk. The article points to three factors in combination: complex financial contexts, regulatory requirements and direct impact on customer outcomes. Together they create an implementation environment where, in its words, "thoroughness trumps speed". Following the article, she would put thoroughness ahead of speed when she redraws the schedule.